**Worked example: two admins write their Claude Science notices**

Priya administers a Team plan organization, and Marcus administers an Enterprise plan organization. Each needs a short notice for members who used the Claude Science desktop app, which has closed.

They start with the date, because the cutoff varied by plan. Pro, Max, Ultra and Team plans had access until it ended on December 16, 2026, while Enterprise plans had January 8, 2027 as their end date. Priya's Team organization fell under the December date, alongside Pro, Max and Ultra. Marcus's Enterprise organization had the later one, so he can't copy Priya's notice unchanged.

Priya's notice:

> Our access to the Claude Science desktop app ended on December 16, 2026. Your saved work won't be deleted, but it won't move to Claude on its own and has to be added. The app can no longer be downloaded.

Marcus's notice:

> Our access to the Claude Science desktop app ended on January 8, 2027. Saved work will not be deleted. It does not transfer automatically, so it needs to be added to Claude. Downloads of the app are no longer offered, whether for a reinstall or for a second computer.

Apart from wording, the two notices differ only in the date. The points about saved work and downloads are the same in both.